Money is tight at a volunteer-run tool library, where borrowers leave notes about the drills and saws they return. The volunteer coder already plans to screen the notes in groups each weekend with the Claude API and now has to fill in the `model` parameter.

Anthropic's batch content moderation example, which places many messages in one prompt, picks the Haiku model `claude-haiku-4-5-20251001`, and the stated reason is lower costs. In Python, with `client` as the SDK client and `assessment_prompt` containing the notes and unsafe categories, the call looks like this:

```python
response = client.messages.create(
    model="claude-haiku-4-5-20251001",  # Using the Haiku model for lower costs
    max_tokens=2048,
    messages=[{"role": "user", "content": assessment_prompt}],
)
```

Grouping is itself a cost-reduction strategy for work that needn't be real time, so the weekend job uses both measures together.